Tomás, a backend developer, wants his Python script to invite colleagues and create workspaces in his company's Claude Console organization. His project still pins an older `anthropic` package, and he has started writing raw HTTP helpers because he found no organization methods on the client.

He can drop those helpers. The Admin API, the set of REST endpoints under `/v1/organizations` for managing an organization, is wrapped in the Anthropic Python SDK as `client.beta.organization`. That namespace first shipped in `anthropic` 1.1.0, so the requirement is `anthropic>=1.1.0`. Upgrading fixes his problem:

```
pip install -U "anthropic>=1.1.0" python-dotenv
```

If Tomás follows the Claude Cookbook notebook "Manage your organization with the Admin API" (published August 26, 2026), he also needs Python 3.11 or later. The notebook uses `python-dotenv` to load credentials from a `.env` file.